Platform coverage for the memory tool, which lets Claude 4 and later models keep files across conversations, extends past the Claude API. The tool has stable status on Amazon Bedrock, Amazon Bedrock (bedrock-runtime), Claude Platform on AWS, Claude Models on Google Cloud (Anthropic managed), Claude Models on Google Cloud (Google managed) and Microsoft Foundry. It is stable on the Claude API as well.